To keep limits tight, the developer of a trivia night generator set the output cap just above the size of a finished question set, counting only the JSON that comes back. Before moving to Claude Opus 5.6, the developer wonders whether that number still holds.

It probably needs to grow. With structured outputs or strict tool use, the features that hold a reply or tool input to a schema, a Claude Opus 5.6 response can use more output tokens than it returns. The visible JSON therefore understates what the request consumes.

Set `max_tokens` to about twice the expected output, with thinking included in the estimate, since thinking is always on for this model. If questions plus thinking are expected to take 3,000 tokens, allow roughly 6,000. The parameter is `maxTokens` in Java and PHP, and `MaxTokens` in C# and Go.